`AnthropicOkHttpClient.fromEnv()` is the preferred way to create a client during local development with the Anthropic Java SDK. It picks up credentials from the environment: `ANTHROPIC_API_KEY`, `ANTHROPIC_AUTH_TOKEN`, or a profile created by the CLI command `ant auth login`. The practice it replaces is hardcoding an API key in the program, which Anthropic advises against.

```java
import com.anthropic.client.okhttp.AnthropicOkHttpClient;

// Prefer this for local dev; don't hardcode a key.
var client = AnthropicOkHttpClient.fromEnv();
```